**Skip the download step for web images?**

*My code currently fetches a JPEG from the web, base64-encodes it, and only then sends it to Claude. It feels like wasted work. Using the Anthropic SDK for C#.*

You can drop the fetch and the encoding. The Claude API C# SDK has a URL source type for images, `UrlImageSource`, and you assign it to the `Source` of an `ImageBlockParam` with the address in `Url`:

```csharp
Content = new List<ContentBlockParam>
{
    new ImageBlockParam { Source = new UrlImageSource { Url = "https://example.com/chart.jpg" } },
    new TextBlockParam { Text = "Describe this chart." },
},
```

That `Content` belongs to a `UserMessageParam`. It has to be an explicit `List<ContentBlockParam>`, because a bare `[...]` there fails with CS9174. `Base64ImageSource` remains the type for inline data, such as a file read from disk.